While checking a sequence problem, a programming-minded contest student writes a loop to print the ninety-ninth term, and the script never finishes.

The math-olympiad skill, in the anthropics/claude-plugins-official repository, warns about this trap in its computation bounds for deep mode, the stage where limited local computation is permitted. Its example is problem A6, with the recurrence b_{n+1}=2b_n²+b_n+1. That sequence grows doubly exponentially, and the skill says b_99 has about 10^{2^98} digits. Its rule is never to compute such objects exactly.

It gives three alternatives. One is to work in ℤ/2^m, keeping only remainders modulo a power of two. Another is to track only the valuation v_p(·), the exponent of a prime p in each term. The third is to prove the recursion modulo the quantity that matters for the problem.